Kwame's company hosts a service that lets Claude look up orders in its inventory system, and his plugin points at that service by URL. As he prepares the plugin's listing, he assumes that one submission covers everything.

The service is a remote MCP server, which his plugin references in `.mcp.json` at the plugin root. When a plugin submitted to Anthropic's directory points at a remote MCP server that the developer runs, the developer submits that server as a connector too.

Kwame therefore has two things to submit. The plugin goes in through the developer portal at claude.ai/directory/manage, where he selects **Submit new** and chooses **Plugin bundle** once the plugin validates and is in a public GitHub repository. The server goes in as a connector. A plugin that has only a skill has no server to submit.